Right after creating or updating an agent in Claude Managed Agents, no extra lookup is needed to learn the number to pin, since both `agents.create()` and `agents.update()` include it in their responses. Save it with the `agent_id`. With that response held as `agent`, the Python SDK can pin a session directly:

```python
session = client.beta.sessions.create(
    agent={"type": "agent", "id": agent.id, "version": agent.version},
    environment_id=environment_id,
)
```

For an agent created earlier, request `GET /v1/agents/{id}` and read the current latest from `.version`.